**Is there one place in the Zoom plugin that lists the environment variables for RTMS?**

Yes. The partner-built Zoom plugin for Claude, kept in the GitHub repository anthropics/knowledge-work-plugins under `partner-built/zoom-plugin`, has an RTMS skill with a reference file at `skills/rtms/references/environment-variables.md`. That file, titled "Zoom RTMS Environment Variables", begins with a table of standard `.env` keys. For each key, the table says when it is required, what it is used for, and where to find the value in Zoom Marketplace. After the table comes a list of optional connection-tuning variables whose names begin with `RTMS_`, followed by a short note on choosing a credential mode.